To see one member's unshared Markdown artifacts for a day, a caller of the Claude API's beta Get Artifact Activity endpoint needs three values. The member is identified by the tagged `user_...` id that responses emit, sharing status is `true` or `false`, and content type is a canonical artifact MIME type or `other`. On `GET /v1/organizations/analytics/artifacts` these go into the `user_id`, `is_shared` and `artifact_type` filter dimensions respectively.

```text
filter[]=user_id:user_...
filter[]=is_shared:false
filter[]=artifact_type:text/markdown
```